**Where do I click to put a monthly spending cap on a single repository for Claude Code Review or PR Steward?**

You need to be an Owner, and the control is in the repository's **Edit** dialog:

1. Open **Organization settings > Claude Ship** (claude.ai/admin-settings/claude-ship#code-review) and click **Edit** next to the repository.
2. Find the **Monthly spend limit** row and click **Add limit** or **Change**.
3. Type an amount into the **Code review** field or the **Steward** field. The two limits are separate, so fill in either or both.
4. Click **Save**.

Enter the amount in US dollars at list price, before discounts. The repository's spend resets on the first of each month (UTC), and your organization's other limits still apply.